A 200 status from the respond request of Anthropic's Safety Cases API (beta) confirms that Anthropic has received the organization's answer. The body of that reply is the Safety Case, which is closed at that point. Its `status.reason.type` field reads `responded`, so a tool can check both the HTTP status and that field after submitting.